**I dropped the Zoom Video SDK UI Toolkit into my web app and everything shows up as raw, unstyled elements. I'm pretty new to this. What did I miss?**

Most likely the toolkit's stylesheet isn't reaching the page. The troubleshooting page for the UI Toolkit in the Zoom plugin, a partner-built Claude plugin in anthropics/knowledge-work-plugins, gives two checks for CSS that isn't loading or a UI that looks unstyled.

First, make sure your code imports the toolkit CSS from this path:

```
@zoom/videosdk-ui-toolkit/dist/videosdk-zoom-ui-toolkit.css
```

Second, if your project goes through a bundler, verify that CSS handling is enabled there. The page names Vite and Next.js as the setups to check.